**Error handling around session creation won't catch a bad MCP token**

Code that only checks whether a Claude Managed Agents session was created will see success even when the attached vault holds an invalid credential for one of the agent's declared MCP (Model Context Protocol) servers. Nor is the failure permanent, since another auth attempt happens when the session next moves from `session.status_idle` to `session.status_running`. To learn that the login failed, watch the session's events for `session.error`, which carries a description of the MCP auth failure.